An executive summary of attribution, as produced with the Attribution PPC & Organic - Automations.app plugin for Claude, leads with the changes in business outcomes that have been independently deduplicated. Credit attributed to sources is presented on its own, apart from those outcomes. The plugin's listing in the Claude marketplace assigns this job to the skill named attribution-executive-readout.